**Choosing how full the context gets before compaction**

Rafael is refactoring a large codebase with Claude Code. He wants automatic compaction to stay on, but he would like it to trigger at a size he picks, around half a million tokens.

The Claude Code setting `autoCompactWindow` does this. It sets how full the context window gets before Claude Code compacts the conversation automatically, and it can go in any settings file:

```json
{
  "autoCompactWindow": 500000
}
```

The value is a number of tokens and must be at least `100000`. Claude Code caps it at the context window of the model in use, so if Rafael's model has a window smaller than `500000` tokens, the model's window is the limit that applies.

Should he remove the key later, Claude Code returns to the default, which is unset. It then picks a window tuned for his model.